A handler that looks for an `action` field in `input` finds none on calls to `computer_toolset_20260801` or `browser_toolset_20260801` in the Claude Messages API; `input` contains just the member's parameters. When one turn brings multiple member calls, they are a batch action and run in order. Member names can collide, since both toolsets have `screenshot` and custom tools might reuse a name. The handler therefore reads `name` together with a second field of the `tool_use` block, one valued `computer` or `browser` and echoed only by member results: `toolset_name`.